**Contributor sharing level**

Contributor is a sharing level for Claude artifacts. A person with Contributor access can use the artifact, save what they enter in it, and comment on it. They can't edit the artifact itself. On Enterprise plans, Contributor is also the highest access available to a user who doesn't have the Artifacts capability.